**Q: A colleague told me to copy the "Expected audience" for our Linked billing app, but I can't find it on the Client authentication tab. Where is it?**

It shows up after you save. On the **Client authentication** tab of your Linked billing OAuth app (beta) in the Claude Console, select the **Identity provider**, set a **Subject pattern** or claim conditions, and click **Save**. The tab then displays the **Expected audience**. Have your identity provider put exactly that value in the `aud` claim of your back end's client assertions, the short-lived JWTs that prove a request to `auth.claude.com` comes from your app. Copy the displayed value as it is instead of guessing one.